An agent built on Claude might be given a deployment tool only once its tests pass, and lose that tool again afterward. Offering and withdrawing tools partway through a conversation can be done without changing the tools array, so the cached prompt prefix remains valid. On Claude Platform this capability goes by the name mid-conversation tool changes.